**I'm always nervous that there's a mistake hiding in my numbers right before I send a report to leadership. Does Claude's Data plugin have anything for checking work first?**

It does: the `/validate` command. In the Data plugin for Claude, `/validate` runs quality assurance (QA) on an analysis before you share it. The plugin calls this step pre-delivery validation, and its purpose is to catch issues before results go to stakeholders. Two examples of such issues are survivorship bias, where conclusions rest only on the cases that made it into the data, and incorrect aggregation, where figures are summed or grouped wrongly. Run it once the analysis is done and before the report goes out.